Cost margin, one of three adoption gates in an eval-driven cost-reduction search for a Claude-powered app, requires a candidate to be strictly cheaper beyond a margin registered in advance. A small dip in cost that stays inside the margin fails. Cost is measured at the stated pricing basis, which means the accounting fixed up front: which price sheet, whether cache-adjusted, and promo or standard rates. Passing also depends on the quality-band and mechanism gates.